**`ExitWorktree` output in the Claude Agent SDK for TypeScript**

`ExitWorktree` reports the action taken on a git worktree (an additional working directory of a repository) and details about the worktree that was exited. Its type in the TypeScript Agent SDK is `ExitWorktreeOutput`. The `action` field is either `"keep"` or `"remove"`, and `originalCwd`, `worktreePath` and `message` are required strings. Four fields are optional: the strings `worktreeBranch` and `tmuxSessionName`, and the numbers `discardedFiles` and `discardedCommits`.

```typescript
type ExitWorktreeOutput = {
  action: "keep" | "remove";
  originalCwd: string;
  worktreePath: string;
  worktreeBranch?: string;
  tmuxSessionName?: string;
  discardedFiles?: number;
  discardedCommits?: number;
  message: string;
};
```